Before diagnosing a Zoom Phone problem, find out which surface the integration uses and how it authenticates. Four surfaces are possible: Smart Embed, webhooks, the Phone REST API, and URI launch (`zoomphonecall://`, `zoomphonesms://`). For authentication, ask whether the app uses user OAuth or Server-to-Server OAuth, and whose identity the token carries. Both questions come from the ask-first routing list in "Forum-Derived Top Questions (Phone)", a reference in the partner-built Zoom plugin for Claude in the anthropics/knowledge-work-plugins repository.